Checking whether pages are indexed, and submitting sitemaps and URLs, are search engine optimization tasks that a user can handle from Claude without changes going through unreviewed. One Claude marketplace listing describes a tool that inspects indexing and makes these submissions, with each change pausing until the user approves it. The tool is Markifact's SEO MCP, offered in the plugin named SEO by Markifact.